The `archive` method on `client.beta.sessions` turns a Claude Managed Agents session read-only, and no unarchive operation exists to reverse it. Its sibling `delete` removes the session permanently. Both live in the SDK's beta namespace and take the session ID, shown here in TypeScript-style form:

```
client.beta.sessions.archive(sessionId)
client.beta.sessions.delete(sessionId)
```

Neither call can be taken back, and finished sessions double as a debugging record in the Console session viewer.